Hashing the entire response from the Compliance API's artifact content endpoint is the wrong way to verify a Claude Enterprise artifact version, since that JSON body also holds fields such as `title` and `artifact_type`. Extract the `content` string, encode it as UTF-8, then measure its length and MD5 digest. Those results correspond to the `size_bytes` and `md5` values from Get artifact metadata.